A developer who already knows which feature of their Claude app needs measuring can say so at the moment they start building the eval. The claude-api skill treats that text as the use-case under evaluation and only checks that it understood correctly, without posing the open question of what to measure. The way to supply it is as an argument to the `/claude-api build-eval` command.